The `host` prefix in a Claude Tag Bundle repository entry marks a GitHub Enterprise host. `host/owner/repo` names one repository there, matching `owner/repo`. `host/owner/*` names every repository that the GitHub App reaches in the organization `owner`, matching `owner/*`. Both forms go only in the Bundle's write access list, `repositories`, and `host` is never `github.com`. The Claude Tag API is in beta for Claude Enterprise organizations only.